**True or false: five claims about App Attest and the Claude API**

App Attest lets iOS and macOS apps authenticate to the Claude API from the device. Each claim below is followed by the verdict.

**1. "We must write our own `DCAppAttestService` calls."** False. On first use, the app requests a challenge from Anthropic, attests the device with Apple's `DCAppAttestService`, and exchanges the verified attestation for an access token, but the Claude for Foundation Models package does all of it and fetches new tokens as old ones expire.

**2. "The Swift interface may still change."** True. Claude for Foundation Models (github.com/anthropics/ClaudeForFoundationModels) is in beta, depends on the OS 27 betas, and might alter its APIs during that period.

**3. "The flow can be tested in the Simulator."** False. A physical device is required, and hardware without a Secure Enclave is also unable to attest. An API key is the way to authenticate during Simulator development.

**4. "If our Developer API key can call Claude Fable 5.2, the app can too."** Not under legacy zero data retention (Legacy ZDR). Claude Fable 5.2 is a Covered Model, one that requires 30-day retention, and App Attest requests to Covered Models from a Legacy ZDR organization return a 400 error. Enabling 30-day retention for the app's workspace clears the error and applies to that workspace's Developer API key requests as well.

**5. "The App integrations list shows only one workspace."** False. The Claude Console page at `platform.claude.com/keys/app-integrations` lists app registrations from all of the organization's workspaces, with a **Workspace** column and filter. To revoke one permanently, open its row's three-dot **More actions** menu, choose **Revoke** and confirm.